How much is riding on a trademark determines the scale of the clearance opinion it needs: a name headed for a product line and a Super Bowl ad weighs more than one used for a one-off pop-up. A full opinion from registered trademark counsel, sized to that investment, is the recommendation marked "Always" in `/ip-legal:clearance`, the first-pass triage skill in Anthropic's claude-for-legal GitHub repository.